**Questions and answers: the Code with Claude session on processes in an AI-native engineering org**

**Which Code with Claude session deals with how Anthropic's engineering bottlenecks changed?**
It is the recorded session on running an AI-native engineering org, given by Fiona Fung.

**What is Fiona Fung's role?**
The session description lists her as Leader for Engineering and Product for Claude Code and Cowork.

**Which bottlenecks does she discuss?**
Review, ownership and hiring are the three named in the description. Fung walks through how these bottlenecks changed at Anthropic, and she also goes through the norms that Anthropic rewrote so that it could keep shipping.

**What does the description identify as the hard part of adopting agentic coding?**
It points to an organization's processes. In its words, "the tool isn't the hard part…your processes are."

**Does that claim cover every use of agentic coding?**
The description ties it to a particular shift. It distinguishes agentic coding as an "individual tool" from agentic coding as an "org-wide default," and it makes the claim about the move from the first to the second.

**Whose experience does the session draw on?**
Anthropic's. Both the changed bottlenecks and the rewritten norms that Fung presents are the company's own, and the description refers to the latter as "the norms we rewrote."

**Can the session be watched?**
Yes. Its page on claude.com offers a recording.